**Why the plugins dialog asks to add a marketplace first**

A request to add a marketplace, appearing in the plugins dialog right after you open a shared plugin link in VS Code, means that your Claude Code doesn't have the plugin's marketplace configured yet. You therefore don't need to set up the marketplace before opening such a link, since the dialog prompts for it. The behavior belongs to the `install-plugin` URL of the Claude Code VS Code extension, which begins with `vscode://anthropic.claude-code/install-plugin` and installs nothing before you choose a scope.